**Q: I deleted the Claude app from my iPhone, so the scheduled task behind my digest widget is off now, right?**

No, it's still running. When Claude makes an iOS Home Screen widget (beta on Pro, Max, and Ultra) that gets content from a scheduled task, the task continues after you remove the widget from the Home Screen, sign out, or delete the Claude app. Each run still counts toward your usage limits.

There are three ways to stop it: ask Claude, delete the task under Scheduled, or delete the widget itself. The last route has exceptions. Deleting the widget doesn't stop a task that's in a project or a task you made yourself, so for those, delete the task under Scheduled.